**Our admin controls plugins and Commercial Legal isn't available to me yet. So I can't do NDA triage in Claude Cowork until it's approved, right?**

You can start now. The Commercial Legal plugin is optional for NDA triage in Claude Cowork. It supplies the `/review` skill as a ready-made starting point, but if your admin manages plugins and it isn't available yet, skip that setup step, because the triage prompt works without it. Put your NDA playbook and standard mutual template in a working folder, then send this prompt:

```
Triage this NDA against our NDA playbook. For each criterion in the playbook, mark whether this paper meets our standard. If everything passes, mark it cleared and route for signature. If anything is off-standard, list only the exceptions with a one-line reason each so counsel reviews just those.
```